Architecture patterns, cost management and operational governance all need careful thought when an organization puts AI agents into practice. That warning accompanies a broader claim that agents create possibilities for organizations whatever their size and whichever sector they work in. Both points are made together in "Building Effective AI Agents," the guide published by Anthropic.